Before an iOS or macOS app can call the Claude API as an attested installation, three things must be in place. One is admin rights: the person doing the setup holds the admin role in the Claude Console organization. Another is the Apple Developer Team ID. The third is an Xcode change, made on the app target's **Signing & Capabilities** screen, where the capability to add is **App Attest**. The app then authenticates using the beta Claude for Foundation Models Swift package.